# Decision guide: which Claude API course module fits your need?

The Claude Academy course "Building with the Claude API" groups its lessons by topic. This guide matches four common developer needs to the module that addresses each.

**You want to write better prompts.** Choose Prompt engineering techniques. After an introductory lesson called Prompt engineering, it teaches being clear and direct, being specific, giving a prompt structure with XML tags, and providing examples.

**You want to learn retrieval and search.** Choose RAG and Agentic Search, where RAG stands for Retrieval Augmented Generation. The lessons introduce RAG, then move through text chunking strategies and text embeddings to the full RAG flow and its implementation. BM25 lexical search and a multi-index RAG pipeline close the module.

**You need a specific built-in capability.** Choose Features of Claude. Its topics are extended thinking, image support, PDF support, citations, prompt caching, and code execution with the Files API. Prompt caching takes three lessons: Prompt caching, Rules of prompt caching, and Prompt caching in action.

**You are deciding how to arrange a multi-step system.** Choose Agents and workflows. Three workflow patterns each get a lesson: parallelization, chaining and routing. The module then turns to agents and tools and to environment inspection, and its last lesson compares workflows with agents.

A project that involves documents can draw on two of these modules. Chunking, embeddings and BM25 are RAG and Agentic Search topics, while PDF support and citations are taught in Features of Claude.